**Eval-Driven Agent Development workshop**

Eval-Driven Agent Development is a hands-on workshop kept in the `eval-driven-agent-development` folder of the GitHub repository anthropics/cwc-workshops. Participants first build an eval for a Claude Managed Agent whose job is to generate slide decks. They then iterate the agent against that eval and look at what it reveals. The README carries a notice at the top: "Workshop materials. Not maintained and not accepting contributions."